Token counts were the only input to a birdwatching app's cost spreadsheet, and the regional migration reports that its agent writes keep hitting their spending limit sooner than the spreadsheet predicts.

The spreadsheet is missing two items. A Claude Managed Agents session budget is compared against the session's list cost, a running total that the platform computes continuously at public list rates. Three things feed it:

- model tokens, at the list price of whichever model served them
- web searches, at $10 per 1,000
- session running time, at $0.08 per hour

A report that makes 150 web searches and runs for five hours therefore adds $1.50 for searches and $0.40 for running time on top of its tokens. The developer should add all three items when choosing `max_list_cost`, whose amount is given in cents: `"600"` means $6.00.